`cma-server-admin` is the admin CLI of self-hosted Claude Managed Agents. It creates environments and their environment keys, the credentials held by workers that poll the server for one environment's work. The tool runs on Linux, on both x86-64 and Arm, and on macOS on Apple silicon. It is a separate program from the server, `cma-server`.